A six-point jump looked like good news to the maker of a Claude-powered board-game rules helper. His eval marks each answer pass or fail, with 25 held-out test cases run twice each. Before he celebrates, the eval hill-climbing workflow (`/claude-api hillclimb`) has him work out the noise for his own set.

For a binary pass rate, the 95% confidence interval half-width is roughly `1/sqrt(n·reps)`, where n counts test cases and reps counts runs per prompt. With 25 cases at 2 reps, that comes to about ±14 points, so six points is well inside the interval. Doubling to 50 cases at 2 reps brings it to about ±10 points. Seeing that figure tells him what his train/test split can and cannot show, and he then chooses the test size and rep count.